# Practice scenario: one Safety Cases collector on Claude Platform on AWS

**Scenario.** A company uses Claude Platform on AWS in several regions and workspaces. It wants a collector that lists Safety Cases, the cases that Anthropic sends for the company to investigate and answer, through the beta Safety Cases API. A developer proposes this plan:

1. Deploy one collector for each region.
2. Repeat the call for each workspace, setting `anthropic-workspace-id` every time.
3. Allow the collector's IAM principal the IAM actions for Safety Cases and nothing more.
4. Run a sample unchanged that sends Claude API credentials to `https://api.anthropic.com`.
5. Treat an empty list as a sign of failed access.

Find the problem in each step, and name what the plan omits.

**Answers.**

1. One collector is enough. Any region's base URL returns the Safety Cases of every region.
2. The `anthropic-workspace-id` header isn't needed for these requests.
3. The principal also needs the two AWS STS actions that every caller needs. Because the Safety Case actions cover every workspace, the company should limit who gets them.
4. The sample must be adapted to authenticate with AWS credentials and to use a Claude Platform on AWS base URL.
5. A 200 response to the list request proves that the caller can list Safety Cases, empty list or not.

**Omissions.** The Compliance API, which contains the Safety Cases API, has to be turned on first, and each request has to send the `anthropic-version` header. Both requirements hold equally on the Claude API and on Claude Models on Google Cloud (Anthropic managed), the other two platforms with the beta.